Elevator technicians use a fault-code helper whose phone screen previews only the top three lines of Claude's reasoning. On Claude Haiku 4.5 those lines are unusually thorough, and the text thins out once a technician taps "more." The developer suspects that something is trimming it.

This is how thinking summaries, the text returned with `display: "summarized"` on the Claude API, read on four models. On Claude Opus 4.6, Claude Sonnet 4.6, Claude Opus 4.5 and Claude Haiku 4.5, the first few lines carry more detail than the rest. Nothing has been lost.

Timing varies by model as well. A summary either streams while Claude thinks or arrives after the reasoning ends. Claude Opus 5.6 and Claude Sonnet 5.6 do the latter, and no request setting changes that. A preview that may run on those two models needs to tolerate a pause with no text.